Rillet is an ERP product listed on Claude Marketplace, where it is categorized as an agentic ERP and marked as powered by Claude. The listing sums up the product in one line: "The agentic ERP built for humans and AI agents to run finance together." The word agentic refers here to AI agents that work inside the system alongside people, carrying out accounting workflows and taking actions on a company's financial records.